`account_status` and `entity_type` are two optional fields of `external_user_details`, the object of platform-stated details on a Claude API user profile (beta, created with `POST /v1/user_profiles`). `account_status` gives the status of the entity's account on the platform and takes `active`, `suspended` or `blocked`. `entity_type` says what kind of entity the profile represents, with four possible values: `individual`, `business`, `non_profit` and `government`.

```json
{
  "external_user_details": {
    "account_status": "active",
    "entity_type": "business"
  }
}
```